The "Safe refactor" prompt in the Claude Code communications kit tells Claude Code to use plan mode, so that the developer gets to review first. The template has placeholders for the module and for the goal of the refactor:

```
refactor [module] to [goal] — use plan mode so I can review first
```

The same kit also advises starting in plan mode for anything that touches multiple files.